The founder of a two-person startup liked chatting with Claude Code from a browser page and thought about using it as an everyday inbox. Then he refreshed the tab and the whole conversation was gone.

That is how the fakechat plugin is meant to work. Its README has a heading that reads "Not a real channel" and states: "This is a dev tool, not a messaging bridge." The plugin has no history and no search, and it comes with no access.json and no skill. It works in a single browser tab that starts fresh on every reload, which explains the empty page he saw. Its purpose is testing the channel contract without an external service: typing a message, watching it reach the Claude Code session, and seeing the reply return.